A doctoral candidate in epidemiology has been pasting a long paper into Claude a few paragraphs at a time, then retyping rows from a spreadsheet export to ask about the data. The process is slow, and the pieces lose their connection to each other.

His university-sponsored Claude for Education account makes the workaround unnecessary. It includes an enhanced context window, meaning more room for text in a conversation, so he can upload hundreds of pages for analyzing lengthy academic papers, research documents and datasets. File uploads are included as well, covering PDF, DOCX, CSV, TXT, HTML and more. He can attach the paper as a PDF and the data as a CSV.

A prompt that exceeds the available context window still produces a length limit error. His university may also have customized certain features, which its IT department can confirm.